**A new admin's questions about Claude Academy, answered**

*I'm an Admin on our Enterprise plan. Can I switch off Claude's help in lessons?*
That help is controlled by "Claude in Academy", the setting for the Claude-powered features on academy.claude.com. On Team and Enterprise plans it is changed by the organization's Primary owner or an Owner, under Admin settings > Claude Academy. Ask one of them; they can change it at any time.

*Can I at least view our learners' progress?*
Yes. Org reports, Academy's report on your members' courses, opens for a wider group: the Primary owner, Owners, Admins, and members whose custom role includes the Analytics permission.

*A colleague says the Org reports item is in her menu too. Is that a mistake?*
No. Every signed-in person sees the menu item. If she lacks access, choosing it shows a message that Org reports aren't available for her account.

*Finance wants a budget line for questions asked in Academy. What should I tell them?*
There is no separate charge to budget for. A question counts toward the asking member's normal Claude usage, just as a chat message does. Where usage credits are turned on for the organization, the existing monthly spend limits apply.

*If a question counts like a chat message, is it stored like one?*
It isn't. Questions and answers from Academy are not saved to chat history in Academy or in Claude, are not added to memory, and are not used to train models. Your organization's existing data retention settings determine how they are retained.